**Q: Is there an official group in the Model Context Protocol community that handles authorization? I keep finding scattered conversations and want the right place.**

Yes. The MCP Authorization Interest Group, often shortened to Auth IG, is the single chartered venue for authorization work on the Model Context Protocol (MCP). Its group type is Interest Group. It brings three kinds of participants together: people who implement MCP, vendors of identity providers, and security practitioners. Anyone may take part, and no formal membership or approval step is needed. To get started, join the `#auth-ig` channel on the MCP Contributors Discord, then start or join a thread for your topic.